**One `receive_response()` call after `interrupt()` and a new query (Python Agent SDK)**

`receive_response()` on the Python Agent SDK's `ClaudeSDKClient` returns the interrupted task's messages, not the new answer, when a query is sent immediately after `interrupt()` and the method is called only once. The code below shows the mistake. To fix it, add a draining `receive_response()` loop between the interrupt and the new query.

```python
# Inside an async with ClaudeSDKClient() as client: block
await client.interrupt()
await client.query("Just say hello instead")
async for message in client.receive_response():
    print(message)  # interrupted task's messages, not the hello
```